**Worked example: ordering the fixes in a preserved-thinking migration**

A team runs a chat product on Claude Fable 5.2 through the Claude API. That model has preserved thinking, so editing anything sent before a `thinking` block invalidates the block. The team's request-building code edits history in several ways.

Before any fix, they settle three things and put them at the top of their report. The scope is the interactive chat path. The quality bar is agreed and recorded. The baseline reads "pending", which is acceptable at this stage because it will be measured later by replaying captured conversations.

Measurement turns up four causes, and each receives a severity tier:

| Cause | Tier | Reasoning lost |
|---|---|---|
| Date re-rendered in the system prompt | 1, accidental | Large |
| Drift from a round trip through the app's message types | 1, accidental | Small |
| Reminder injected each turn, then stripped | 2, fixable | Moderate |
| Rolling truncation | 3, recurring | Large |

One engineer proposes labelling a long, badly broken conversation as "tier 3". That misplaces the label. Tiers describe causes: rolling truncation is tier 3 wherever it shows up, and the date in the system prompt is tier 1 even in the worst-hit conversation.

The ranking sorts on tier first. The amount of reasoning lost then orders causes that share a tier, which places the re-rendered date ahead of the round-trip drift.

Another engineer suggests turning on `drop_block` and skipping the list. The team declines, since dropping swaps the 400 error for unnoticed loss of reasoning and leaves all four edits in place.